The example that Anthropic calls "Build an agent that thinks across tool calls" walks through building a small inventory agent on the Claude API. That agent does two things with thinking, which is the reasoning Claude performs before it answers: it reasons between tool calls, and it keeps that reasoning from one turn to the next. Thinking blocks, the parts of a response that hold this thinking, must be stored and sent back during a tool loop. In other turns, sending them back is recommended. Thinking is stable on supported models, including `claude-sonnet-5-5` and `claude-opus-5-5`.